A Claude API request can include valid search results, with a type, source, title and content on each, and still return an answer without citations. Supplying only the required fields leaves citing disabled, since that is the default state. The missing piece is an explicit opt-in: adding the optional `citations` field with the value `{"enabled": true}` to the `search_result` blocks.